**Before and after: a first draft for Claude Fable 5.2, corrected**

A developer building a recipe assistant in PHP writes this first request to the Claude API:

```php
$message = $client->messages->create(
    model: 'claude-fable-5-2',
    maxTokens: 16000,
    messages: [['role' => 'user', 'content' => $question]],
);
```

The draft names no fallback model. Because refusal fallbacks apply only when a developer opts in, a refused request here ends without a second model being tried. For new `claude-fable-5-2` code the recommended default is to include the server-side `fallbacks` parameter, so the draft is revised:

```php
$message = $client->beta->messages->create(
    model: 'claude-fable-5-2',
    maxTokens: 16000,
    messages: [['role' => 'user', 'content' => $question]],
    fallbacks: [['model' => 'claude-opus-4-8']],
    betas: ['server-side-fallback-2026-07-01'],
);

if ($message->stopReason === 'refusal' && $message->stopDetails !== null) {
    echo "Category: " . $message->stopDetails->category . "\n";
    echo "Explanation: " . $message->stopDetails->explanation . "\n";
}
```

Four things changed between the versions.

1. The call moved from `$client->messages` to `$client->beta->messages`, since server-side fallback is a beta feature.
2. The `fallbacks` argument lists `claude-opus-4-8` as the model to fall back to. It is an array of entries, each with a `model` key.
3. The `betas` argument supplies the beta header `server-side-fallback-2026-07-01`.
4. A guard now tests two conditions, that `stopReason` equals `'refusal'` and that `stopDetails` is not null, before it touches `category` or `explanation`.

This form depends on the provider supporting fallbacks on the server. Where a provider lacks that support, the retry has to happen on the client side instead.